`CountTokens` is an Amazon Bedrock API, and it is the means by which token counting is provided for Claude on Amazon Bedrock (bedrock-runtime). Token counting determines the number of tokens in a message before the message is sent to Claude. On bedrock-runtime this route serves Claude Opus 4.6, Claude Opus 4.5, Claude Sonnet 4.6 and Claude Haiku 4.5, which are the only models with token counting support on that platform.